**How does the Anthropic C# SDK decide whether to retry a failed Claude API request, and how long does it wait? Purely by status code?**

The status code isn't the only input. Normally the SDK retries connection errors, timeouts, 408, 409, 429 and 5xx responses. When a response carries an `x-should-retry` header, whose value is `true` or `false`, the SDK follows that header instead of the status. A status on the usual retry list is not retried if the header says `false`, and `true` calls for a retry whatever the status.

The delay is a separate decision. Between attempts the C# SDK waits as long as the `retry-after` header says. Otherwise it uses a short exponential backoff, meaning waits that grow from one attempt to the next.